`getRecordingClient()` is the method on the Zoom Video SDK for Web client that returns the recording client, the object that carries the cloud recording methods. The Zoom plugin's recording guide calls it after the session has been joined:

```javascript
// Get recording client after joining session
const recordingClient = client.getRecordingClient();
```

Methods such as `canStartRecording()`, `startCloudRecording()` and `getCloudRecordingStatus()` are then called on `recordingClient`.